A bike-share company has a Claude-powered ride-report classifier written against the first-party Claude API, and its maintainer fears that reaching Claude through the company's AWS account means learning a new set of endpoints. Claude Platform on AWS, which Anthropic operates and AWS authenticates and bills, removes that worry. It serves the same API endpoints as the first-party Claude API, so the request paths stay familiar.

Only three things differ:

1. The base URL, whose hostname is `aws-external-anthropic.{region}.api.aws`.
2. The authentication method, which is AWS SigV4 request signing or an API key.
3. The `anthropic-workspace-id` header, which identifies the workspace a request targets. It is required on inference and resource requests, but not on Admin API requests.

The maintainer can treat the move as a change to connection settings rather than a rewrite of the classifier's calls.